A Claude Managed Agents session (beta) may retry after reporting an error, so a shell script watching it should show the problem and continue reading. With Anthropic's `ant` CLI 2.14.1 or later and `jq`, the script opens `ant beta:sessions:events stream` with a transform containing `err:error.message`, then extracts the message from each failing event with `jq -r '.err // "unknown"'`. The event that gets this print-and-continue treatment is `session.error`, while the loop's exits are reserved for `session.status_idle` and `session.status_terminated`.